On match nights, a sports desk's live-blog assistant needs details that go stale within minutes: how old the score feed is, when the blog closes, and whether the editor has switched on auto-approve for posts. Rewriting the system prompt for each change keeps breaking the prompt cache.

Mid-conversation system messages in the Messages API suit facts that must be authoritative but shift too often for the cached prefix. Freshness notes, session deadlines and tool-availability changes all qualify. So does state that the application itself observes, such as files changed on disk, a toggled auto-approve setting, or a remaining token budget that has dropped below a threshold.

With a supported model such as Claude Opus 5.6, append the note to `messages` under the role `"system"`:

```json
{"role": "system", "content": "Score feed refreshed at 21:40. The blog closes at 22:15. Auto-approve is now off."}
```

It carries operator-level weight, and earlier turns stay cached.